**Decision guide: which kind of subagent for a Claude Agent SDK application?**

A subagent in the Claude Agent SDK is a separate agent instance that your main agent spawns for a focused piece of work. Subagents keep context isolated, let analyses run in parallel, and carry specialized instructions that would otherwise enlarge the main agent's prompt. There are three ways to get one.

| Approach | What you do |
| :- | :- |
| Programmatic | Pass definitions through the `agents` parameter in your `query()` options |
| Filesystem-based | Write agents as markdown files in `.claude/agents/` directories |
| Built-in | Define nothing; Claude can use the `general-purpose` subagent |

**You are writing an SDK application and need a specialist.** Define it in code with the `agents` parameter of `query()`. Of the three approaches, this is the recommended one for SDK applications.

**You prefer to keep agent definitions as files.** Markdown files in a `.claude/agents/` directory also create subagents.

**You have no specialist in mind.** The `general-purpose` subagent is built in. Claude can invoke it at any time through the Agent tool, even when you have defined no subagents at all.

**How to tell that a custom subagent is worth defining.** Look for knowledge that matters to one kind of task and is clutter for the rest. Each subagent can have its own tailored system prompt with specific expertise, best practices and constraints. Database work is a typical case: a `database-migration` subagent can carry detailed guidance on SQL best practices, rollback strategies and data integrity checks. In the main agent's instructions, that same material would be unnecessary noise.